**Dataclass or TypedDict as a structured-output schema**

A standard Python dataclass or a TypedDict is what Anthropic's agent-sdk-workshop uses to define the schema for structured output from a Python Claude Agent SDK agent. Structured output means the model returns JSON validated against that schema. Each field declared on the class names a part of the expected result and gives its type. The workshop's own example takes the dataclass route and begins like this:

```python
from dataclasses import dataclass, field

@dataclass
class AccountBriefing:
    account_id: str
```